A property-management company runs a dozen assistants, one per building, and has been cramming house rules, an admin note and internal tags into one long text blob. The developer wants each in its proper place.

Claude Managed Agents offers three optional fields on `agents.create()`, the call that defines a reusable agent. `system` is the system prompt that defines behavior, up to 100K characters. `description` describes the agent in up to 2048 characters. `metadata` holds arbitrary key-value pairs: at most 16, with keys up to 64 characters and values up to 512.

```ts
const agent = await client.beta.agents.create({
  name: "Maple Court Assistant",
  model: "claude-opus-5-6",
  system: "You answer tenant questions about Maple Court.",
  description: "Tenant help for one building.",
  metadata: { building: "maple-court" },
});
```

In this TypeScript example, the house rules belong in `system` and the tags in `metadata`.